The `--channels` permission relay was added in Claude Code 2.1.81. It builds on `--channels`, the flag that allows MCP servers to push messages into a session. Through the relay, channel servers that declare the permission capability can forward tool approval prompts to the user's phone. Version 2.1.83 then disabled `AskUserQuestion` and the plan-mode tools whenever `--channels` is active.